Longer tool chains and more specialized tools widened the accuracy gap between Claude and the other models that Vapi tested, according to Dev Seth, who manages product engineering there. The workload he described often involves ordering a dozen tools correctly and tuning an assistant's settings over many interdependent configs, and he said "Claude gets the full chain right far more often." Vapi had experimented with Claude Opus, Sonnet and Haiku, though Seth named no version. The workload belongs to Composer, Vapi's AI agent for building voice agents through conversation.